**Do I need to vet image links in messages that strangers write, or do my server's settings filter them? This is self-hosted Claude Managed Agents.**

Vet them yourself. The web and MCP settings on your server don't cover images and documents sent by URL. The Claude API can load them from any site, and it can do so even when web tools are off. That matters because a URL can carry data to the site that it names, so a link in an untrusted message is a possible path for data to leak.

Check the URLs in messages from untrusted sources before you send those messages to a session. An organization admin can also turn off images and PDFs by URL in the Claude Console, which affects every application in that organization.